**Q: Our MCP server, built on TypeScript SDK v2, runs over HTTP. Can I reuse a stdio-style self-check script by changing how the client connects?**

Yes, the transport is what changes. The SDK v2 guide in Anthropic's mcp-builder skill says to start the HTTP server first:

```bash
TRANSPORT=http npm start
```

Then connect the test client with `StreamableHTTPClientTransport` in place of `StdioClientTransport`. It is imported from `@modelcontextprotocol/client` and takes the server's URL:

```typescript
import { Client, StreamableHTTPClientTransport } from "@modelcontextprotocol/client";

const client = new Client({ name: "smoke-test", version: "1.0.0" });
await client.connect(new StreamableHTTPClientTransport(new URL("http://127.0.0.1:3000/mcp")));
```